**Q: A colleague's pull request still calls `toBuilder()` on a `MessageParam`, and CI fails on our Claude Java SDK v3 branch. Is there a replacement builder?**

`MessageParam`, the type for one message sent to Claude, has no builder in v3, the Java SDK version for API version `2026-10-21`. Both `MessageParam.builder()` and `toBuilder()` were removed. You create a message with the factory method for its role: `ofUser`, `ofAssistant`, or `ofSystem`.

```java
// v2
MessageParam message = MessageParam.builder()
    .role(MessageParam.Role.USER)
    .content("Hello, Claude")
    .build();

// v3
MessageParam message = MessageParam.ofUser("Hello, Claude");
```

The method name now states the role, so the separate `.role(...)` call disappears. Search the branch for both removed methods, since either one breaks the build.